A `document` content block in Claude's Messages API holds a PDF through one of three kinds of source. The platform in use determines which kinds are available, so confirm that before choosing. Among the available kinds:

1. A URL suits a PDF hosted online.
2. Base64-encoded data suits a PDF on the local system or one that has no URL.
3. A `file_id` from the Files API suits a large PDF or one that will be used repeatedly.